**Q: If my background job hangs, will the Claude Messages API eventually time out the tool call that I marked `"running"`?**

It won't. With async tools, where a slow call is first answered with `status: "running"` and completed later, the API measures no timeout. It also keeps no connection open during a wait and doesn't report which calls are running.

The API reads a call's state only from the conversation. A `tool_result` block with `status: "running"` leaves the call open, and any other `tool_result` block for that call ends it. A hung job's call is therefore still running until a final result for it is in `messages`. Noticing the hang and deciding when to send that final result are up to your application.